The beta value `managed-agents-2026-04-01` and the version `2026-10-21` both appear in the example curl requests that rotate a session resource's token on the Claude API. The first goes in `anthropic-beta` and the second in `anthropic-version`, while the JSON body is declared with `Content-Type: application/json`. Those requests target Update Session Resource, `POST /v1/sessions/{session_id}/resources/{resource_id}`, in the Managed Agents beta.